**Why does StudyFetch's CEO compare AI to Microsoft Word?**

Esan Durrani, CEO and co-founder of StudyFetch, uses word processing as an analogy for why students should learn AI. In Anthropic's case study on StudyFetch he said, "Today's students need to master AI just like previous generations learned word processing." When StudyFetch demonstrates its Claude-powered platform to institutions, Durrani said, the team reminds them how teaching students to use Microsoft Word or Google Docs became essential. His conclusion: "AI is that next essential skill." The argument reflects StudyFetch's view that AI is a fundamental skill for the future workforce and more than an educational tool.